A data scientist runs jobs with many subagents and never reads the short updates describing what each one is doing. She would like to stop those updates, along with the extra requests made to write them.

Claude Code has an environment variable for this, `CLAUDE_CODE_DISABLE_AGENT_PROGRESS_SUMMARIES`. Setting it to `1` turns off subagent progress summaries, and it also turns off the requests that write them:

```bash
CLAUDE_CODE_DISABLE_AGENT_PROGRESS_SUMMARIES=1 claude
```

The variable was listed in the changelog for Claude Code 2.1.323, which notes that it has been available since 2.1.318 and links it to issue anthropics/claude-code#86879. She can therefore use it on 2.1.318 or any later version, and does not need 2.1.323 specifically.